Registered falsifiers and predicted intervals turn each round of a Claude cost-reduction search into a correction of the optimizer's own predictions. A falsifier is an outcome named in advance that would show a lever is dead. In one measured search, both of the optimizer's round-2 cells (tested configurations) landed just below its intervals. It said so and re-centered, and the falsifier it registered for round 3 cleanly caught that the prompt lever gave no win.